Fetching activity summaries from the Claude Enterprise Analytics API involves a field name that no longer echoes the name of the response. A client written for an earlier version looks for `summaries`, which Claude API version `2026-10-21` stopped including. When the `anthropic-version` request header is moved to `2026-10-21`, the lookup in the activity summaries response should be changed to `data`.